**Questions and Answers: Does Claude's CMS Coverage Connector Fit My Work?**

The CMS Coverage connector gives Claude access to the Medicare Coverage Database from the Centers for Medicare & Medicaid Services (CMS). It searches National Coverage Determinations (NCDs, nationwide policies), Local Coverage Determinations (LCDs, regional policies), billing articles and policy updates.

**I supply CPAP devices. Can I check coverage by area?**
Yes. Suppliers of durable medical equipment (DME) can look up LCD policies by geographic region for CPAP devices, wheelchairs, oxygen systems and similar equipment.

**I study how coverage differs between regions. Is it useful?**
Policy researchers can use it to compare how LCDs vary regionally and to track national coverage decision-making.

**Our market access team is preparing a device launch. Does it help?**
Medical affairs and market access teams can research the coverage landscape for medical devices, procedures and treatments to inform commercialization strategies.

**I run a clinical trial. What can I confirm?**
Investigators can verify the Medicare coverage status of procedures and services used in a research protocol.

**Which items do the policies address?**
They settle whether, and in what circumstances, Medicare pays for medical services, procedures, DME, laboratory tests and injectable drugs administered in medical settings, throughout the United States.

**Why can't I find a prescription drug formulary?**
Formularies belong to Medicare Part D, which the connector does not include. It is limited to Part B.

**What about an inpatient hospital stay?**
Inpatient hospital coverage is Part A, and it is also outside the connector.